**Q: My friend says paying for Claude Max only raises your limits and nothing else changes. I like trying new releases early. Is she right?**

She is missing one benefit that matters for you. Higher usage limits than Pro are part of the Claude Max plan, but subscribers also receive priority access to Anthropic's newest models, features and products. That puts Max subscribers among the first people to try what Anthropic releases. If getting early hands-on time with new Claude models and features is something you value, count priority access as part of what the Max subscription includes, alongside the extra usage.